**On stdio I opened a second MCP subscription, and the next message I read was a notification for my first one, not the acknowledgment. I thought the ack always came first?**

It comes first within its own subscription, which is different from being next on the wire. With the stdio transport in the Model Context Protocol (MCP) 2026-07-28 specification, every `subscriptions/listen` subscription shares a single channel. The rule that `notifications/subscriptions/acknowledged` leads is therefore defined per subscription ID and not per channel.

Messages that belong to other subscriptions MAY be interleaved before the acknowledgment, so what you saw is allowed. The violation would be a notification carrying the new subscription's ID arriving before its acknowledgment. Sort incoming messages by `io.modelcontextprotocol/subscriptionId` rather than by arrival position.